**Async tools in the Claude Ruby SDK**

`wait_20261101` is the `type` of the wait tool, and in the Claude Ruby SDK it is declared as a plain hash in `tools`. Claude calls that tool when a slow call is pending and nothing else remains to do or say. `status: "running"` on a `tool_result` tells the Messages API that a second result for the same call will come. `max_retries: 10` on `Anthropic::Client.new` gives the client 10 retries.

```ruby
Anthropic::Client.new(max_retries: 10)
# entry in tools
{type: "wait_20261101", name: "wait", max_wait_seconds: 600}
# on the tool_result
status: "running"
```